**Do Claude usage credits ever expire?**

The purchase date decides it. Usage credits, which pay for usage beyond the included limits on Pro, Max and Ultra plans, generally expire 12 months after purchase if you bought them on or after December 7, 2026. Credits bought before that date don't expire. Certain jurisdictions have different expiration dates, and Anthropic's Consumer Credit Terms (anthropic.com/legal/consumer-credit-terms) give the details. You can check your own dates on the Usage page in Settings, and Anthropic sends you an email before your purchased credits expire.